**Q: I turned up the memory tool while sketching a tutoring bot that should remember each student's progress between lessons. Is it enough to add the tool, or is there something to build?**

There is something to build. On the Claude API, memory is a client-side tool, meaning Anthropic defines it but your harness (the code around Claude that runs tool calls) executes it. Claude reads and writes files under a `/memories` directory, and the storage backend behind that directory is yours to implement. No hosted storage comes with the tool.

It is still the right choice for your bot. Memory is the Anthropic-provided tool for saving context across sessions, so Claude can write notes about a student at the end of one lesson and read them in the next.